Per-message `effort` is an effort setting carried in a system message's `output_config`. On Claude Models on Google Cloud (Anthropic managed) it is in beta for ten models: Claude Fable 5.2, Claude Mythos 5.2, Claude Fable 5.1, Claude Mythos 5.1, Claude Opus 5.6, Claude Opus 5.5, Claude Opus 5, Claude Sonnet 5.6, Claude Sonnet 5.5 and Claude Haiku 5.5. The feature's beta name is `mid-conversation-output-config-2026-07-01`.